**Does auto mode's classifier in Claude Code still cost me extra? I'm on the Claude API.**

As of Claude Code 2.1.278, auto mode defaults to the server-side classifier for Claude API users, and that classifier does not charge for classifier overhead. The same default applies to Enterprise users and to sessions on Bedrock, Vertex, Foundry and gateways. A billed path still exists, though: a session can fall back to a classifier that is billed, and Claude Code warns you when that fallback happens. Anthropic's changelog points to https://code.claude.com/docs/en/auto-mode-classifier-billing for more on this change.